The noise-band test for prompt variants decides when prompt rounds finish in an eval-driven Claude cost-reduction search. Each new variant is compared with the incumbent, the best prompt so far, and it counts as better only if its advantage exceeds the noise band, the eval's ordinary variation between runs. One variant that falls short does not end the rounds. Two in a row do. This signal works alongside a cap of about 3-4 rounds per model.